A colleague handed over an eval for a youth-soccer match-recap writer on the Claude API, already divided into train cases for tuning and test cases held out for checking. The new developer has no idea how the division was made and wants to verify it before the first round of hillclimbing, the repeated tune-and-score loop.

The baseline run provides the test. She computes the mean score on train and the mean on test, then checks that they agree within noise. For a pass-rate, the noise floor is roughly `1/sqrt(n·R)`, with n cases and R repeated runs. If the two means do not agree within noise, the split gets re-drawn before round 1. A valid re-draw is random and stratified by `tags[0]`, the first tag on each case, never based on baseline score, so both halves come from the same population.